Your project ID and a region are the two values that Python code passes at client creation after migrating to Claude Models on Google Cloud (Google managed). The earlier code for Claude Models on Google Cloud (Anthropic managed) used `from anthropic import AnthropicGoogleCloud` and `client = AnthropicGoogleCloud()`, with no arguments. For the global endpoint, the new version reads as below, where `MY_PROJECT_ID` is a placeholder for your real project ID:

```python
from anthropic import AnthropicVertex

project_id = "MY_PROJECT_ID"
region = "global"

client = AnthropicVertex(project_id=project_id, region=region)
```

The class that takes those values is `AnthropicVertex`.